# Comparison: unit tests, code graders, and judges in anthropics/commerce-agents

The commerce-evals skill in the commerce-builder plugin divides the checking of a shopping or merchant agent among three mechanisms. The anthropics/commerce-agents repository ships no eval harness for running cases, since, according to the skill, a case only has meaning against the builder's own catalog, orders, and fixtures.

| Mechanism | What it covers | What it works from |
|---|---|---|
| Unit test | Gate behavior that needs no model: provenance, caps, guardrails, approval | `FakeClient` in `commerce_common/testing.py` |
| Code grader | Every key in a case's `expected` object except `rubric` | The events a turn yields (`commerce_common/streaming.py`) |
| Judge | The `rubric` key | The transcript, passed as quoted material |

The second and third rows are evals, and evals cover what the model decides.

**Code graders** inspect `tool_call` names and arguments, `tool_result` events with `status` `blocked` and the gate in `reason`, `ui` component names, the last `cart_update` or `change_update`, and the reply text. The skill directs grading at final tool arguments and the state they produced, such as the ids on the last presentation call, the fields on the staged change, and the cart and memory store once the turn ends. Wording in the reply is graded only for strings that must or must not appear.

**Judges** are called once per dimension, for example budget respected, no invented availability, or trade-off stated. Each call returns structured output containing a verdict and a reason. Tool results and component payloads are part of the quoted transcript. A transcript too long for the judge's window is cut from the start, which preserves the graded turn, and the outcome records that truncation happened.